A week after shipping a change to an edtech company's coding agent, its author suspects a bug. The agent maintains a quiz engine, with Claude Fable 5.1 as the lead agent delegating to subagents (helper agents). The launch tool returns immediately, results arrive in later `user` messages, and a separate wait tool exists. Yet in many runs the lead delegates and then simply waits.

That pattern is expected. Claude Fable 5.1 still often waits for its subagents even when the harness allows it to continue. The time savings come from the other runs, where the model carries on with different work while the subagents are busy. On coding tasks the benefit is a lower average time to completion at similar quality, token usage, and cost, so the author should compare averages across many runs instead of judging a single trace.